**Question:** I'm starting the compromise response for a Claude Enterprise MCP tunnel and plan to revoke connect tokens, but the tunnel's page has no **Connect tokens** section at all. Is the page broken?

**Answer:** That missing section is one of three signs that a different procedure comes first. If the tunnel's page lacks **Connect tokens**, shows a **Beta** badge, or shows a **Beta token**, begin with the response for a research preview tunnel before anything in the compromise response.

One exception prevents a loop: if the research preview steps are what sent you to the compromise response, skip this detour and carry on with the compromise steps.